The companion guide to Anthropic's commerce agents blueprint walks through the architecture, latency, and cost techniques, and it explains how to evaluate an agent. The blueprint that it accompanies, announced in a changelog entry dated Sep 2, 2026, is a working reference for building a shopping agent that acts for the customer and a merchant agent that acts for the store, both with Claude.